**Q: What actually happens, step by step, when someone is put forward for a role like Member or Maintainer in the MCP project?**

Advancement in the Model Context Protocol (MCP) project follows five steps:

1. The nominee or a sponsor opens an issue in the specification repository (github.com/modelcontextprotocol/modelcontextprotocol) using the nomination template, linking to the contributions that meet the role's requirements.
2. Sponsors confirm their support in the issue thread.
3. The community gets a 7-day comment period.
4. The approving body makes its decision and records the outcome in the same thread.
5. Access is provisioned through the access repository (github.com/modelcontextprotocol/access), and the new role-holder completes onboarding.

The number of sponsors and the approving body depend on the role being sought.